# When your Claude account and your Slack workspace belong to different organizations

A Slack workspace that uses Claude Tag is paired with a Claude organization. If you select **Connect Claude account** and sign in with an account from some other Claude organization, the connection is refused and no link is left behind. You see the refusal twice: on the browser page, which names the mismatch, and in a Slack DM from Claude. In a workspace paired on its own, that DM is headed "This workspace is connected to a different Claude organization."